Diego maintains an event-planning app on the Zoom App Marketplace and notices his database still holds rows for companies that removed the app. He needs a way to react when a customer leaves.

The Zoom plugin's Marketplace Publishing & ISV Guide handles an uninstall through the `app_deauthorized` webhook event, a notification received at the app's webhook endpoint:

```javascript
app.post('/webhook', async (req, res) => {
  const { event, payload } = req.body;
  
  if (event === 'app_deauthorized') {
    const accountId = payload.account_id;
    await db.query('DELETE FROM zoom_installations WHERE account_id = $1', [accountId]);
    // Optional: Delete customer data per compliance requirements
    await cleanupCustomerData(accountId);
    console.log(`App deauthorized for account: ${accountId}`);
  }
  
  res.status(200).send();
});
```

The handler reads `payload.account_id` and deletes that account's row from `zoom_installations`, the table holding each customer's tokens. Deleting the customer's other data is marked optional, done per compliance requirements. It then returns 200. The guide also lists missing deauthorization handling among common reasons that apps are rejected in review.